An administrator reviewing an incident finds that the agent's creator, who isn't an administrator, has already paused the agent on the self-hosted Claude Managed Agents server. The administrator wants the agent to stay paused until an administrator decides otherwise. Pausing the already-paused agent again accomplishes that: the pause becomes the administrator's, and with the built-in roles, lifting it then takes an administrator.